When a skill is told to "flag a difference over 0.50" or to find "expenses over 25 with no receipt," the number is read in the currency the business invoices in. No conversion is needed, because the cut-offs `0.50`, `25` and `200` are judgment lines for rounding and attention and are not legal ones. Anthropic's Small Business plugin sets this out in its currency and locale rule, the file `small-business/shared/currency-and-locale.md`.